The bill for a marine weather-briefing app came in higher than forecast, and the founder suspects a recent trial that kept some Claude processing inside the US. She wants to know how much of the traffic and the spend belonged to that trial.

The Usage and Cost Analytics API on Claude Platform answers this, because it tracks usage and costs by inference geo. Inference geo is the data residency setting for where model inference runs. It takes the value `"us"` (US-based infrastructure only) or `"global"` (the default, any available geography).

The split explains the bill because the two values are priced differently. On Claude 4.6 and later models, `inference_geo: "us"` costs 1.1x the standard rate for input tokens, output tokens, cache writes and cache reads, while `"global"` uses standard pricing.